Before recommending any new tool to his staff, the operations lead at a delivery company with a depot full of electric vans wants a plain list of what it can actually do. He is looking at the Monta plugin in the Claude marketplace, which operates EV charging infrastructure through the Monta API. According to its listing, the plugin lets users list sites and charge points, inspect charges and their cost breakdowns, and pull charger and utilisation reports. It also lets them investigate charging sessions that failed or got stuck, and manage teams, price groups and webhooks. For his depot, the list covers two recurring jobs: seeing what a van's charge cost and looking into a session that never finished. The plugin requires Monta API credentials created in Monta Hub, followed by `/monta:setup` after installation.